**Q: How do I tell whether this Slack channel is hooked up to our warehouse for Claude Tag?**

Ask Claude in the channel itself:

```text
@Claude what can you access from this channel?
```

That message is the way to check which connections the channel has. For charts of warehouse metrics, look for a data warehouse connection, such as BigQuery or Snowflake. It is required for those charts, since it runs the queries behind them.

When the connection you need isn't there, an admin can add it to the channel. In the meantime, Claude Tag can still chart the channel's message history, like how long requests waited for a first reply, because those charts need no connection.